Permission decides what Claude touches in a user's apps. A conversation is read only if the user allows it, and information is saved only to a connected app and only after permission is granted. These limits hold even as Claude's reach and working area grow, which happens each time the user enables another connection in Claude.